The `cold-start-interview` skill of legal-builder-hub (in Anthropic's anthropics/claude-for-legal repository) carries old configuration forward. It looks for a populated CLAUDE.md, meaning one with no `[PLACEHOLDER]` markers, at the old cache path:

```
~/.claude/plugins/cache/claude-for-legal/legal-builder-hub/*/CLAUDE.md
```

If such a file is there and none exists at the config path, `~/.claude/plugins/config/claude-for-legal/legal-builder-hub/CLAUDE.md`, Claude is told to copy it to the config path and tell the user what was migrated.